**My test from a limited sandbox passed. Am I done?**

*I ran every Claude API call in our Managed Agents sandbox scripts this morning and none errored, so I concluded that the `limited` networking restrictions don't touch us.*

A passing test doesn't prove that. In Claude Managed Agents (beta), some errors from the Claude API restrictions on `limited` cloud sandboxes reach sandboxes in stages, so a call that succeeds now might still need to move. Before December 14, 2026, the API also accepts many of the restricted calls. Review each call by what it does and by which Claude organization owns its key, rather than by today's response. Calls that the restrictions cover should be moved out of the sandbox.